Will a one-line update wipe out the house style? An engineer at a sports news outlet hesitates before telling the match-report agent that kickoff has been delayed. The agent's definition holds pages of editorial rules, and her plan is to resend all of them alongside the update to be safe.

She can send only the new line. In Claude Managed Agents (beta), the server appends the content of a `system.message` event to the session's system context as a `role: "system"` turn. The top-level system prompt is not replaced. That prompt is set by the `system` field on the agent definition, which is `System` in C# and Go and `system_` in Ruby.

After the event, the editorial rules remain in place, and the note about the delay applies to the accompanying turn and all later turns. The event requires a primary model that supports mid-conversation system messages.